**Q: I saw something about Claude getting a dictation feature. What is it, and when was it announced?**

The feature is called quick write, and the Claude changelog announced it on December 17, 2026, in an entry titled "Dictate with quick write." It is a voice feature of Claude Desktop, the Claude app for computers, and the announcement described it as rolling out in beta. With quick write, you dictate with Claude into other apps on your computer, so you do not have to be working in the Claude window. Whatever you say is typed at the spot where your cursor is in the app you are using.